Say that something leaked from a Claude Enterprise research preview MCP tunnel, and it wasn't the **Beta token**, a Tunnels API key, a cluster, a host or an Owner's account. The tunnel's page says "Use connect tokens for this tunnel" or shows a Beta token. Compare the exposure with the compromise cases first, and if one matches, use the compromise procedure. If none matches, the right path is the ordinary one called "Respond to a leaked token."